A newsletter editor asks her Discord bot for drafts, and the long ones arrive broken into several messages, sometimes in mid-sentence. She wonders if she can get one big message, or at least cleaner breaks.

Two settings in the Claude Code Discord plugin, from Anthropic's claude-plugins-official repository, govern this. `textChunkLimit` is the threshold at which a long reply is split. Its hard ceiling is 2000 characters, because Discord rejects anything longer, so a single larger message is not possible.

Cleaner breaks come from `chunkMode`, which picks the split strategy. The value `length` cuts exactly at the limit, while `newline` prefers paragraph boundaries. She can set both keys:

```
/discord:access set textChunkLimit 2000
/discord:access set chunkMode newline
```